A catering company's manager wants two assurances before its Claude chat agent answers event planners. It must never state a headcount deadline that differs from the real one, and it must never agree to hold a date or lock in a menu price, which only sales staff may do.

Each wish matches a guardrail in Anthropic's customer support agent guide. Cross-checking information means verifying that the agent's responses align with the company's policies and known facts, so a stated deadline gets compared with the caterer's actual policy. Avoiding contractual commitments means ensuring that the agent makes no promises and enters no agreements that it is not authorized to make, so "consider the date yours" is off limits. The first guardrail covers what the agent claims is true, and the second covers what it agrees to.